**A Windows registry value that Claude Desktop ignores**

A Windows administrator at an accounting firm added an organization sign-in restriction under the current user's registry policy. Employees can still sign in to Claude Desktop with personal accounts. The firm's other Claude Desktop policy values sit in the machine hive.

The mismatch explains the symptom. Claude Desktop ignores user policy (`HKCU`) when machine policy (`HKLM`) holds any value, so a key placed in `HKCU` on these computers has no effect.

On Windows, `forceLoginOrgUUID` is set as a String value (`REG_SZ`) in the same hive as the managed profile's other keys. Here that means `HKLM`. She enters the firm's Claude organization ID without braces or quotation marks and restarts the app after the policy reaches the device. The computers need Claude Desktop 2.37337.0 or later, because earlier versions ignore the Enterprise Admin Console when this key is set.